Two properties of a Claude Managed Agents (beta) webhook delivery get checked on arrival: its signature and its timestamp. A Rust receiver does not need to write either check by hand. It collects the unmodified request body along with the request headers and hands both to one SDK method, which covers signature and timestamp together. That method is `verify`, reached through `client.beta().webhooks()`:

```rust
// body: the raw request body; headers: the request headers
let event = client.beta().webhooks().verify(&body, &headers)?;
```